The listing for the iMessage plugin for Claude Code states that "Security is a core design principle." Among the measures it names, three cover files, pairing and unattended use. File sending blocks config directory paths. The codes used to pair and approve a contact expire after one hour. A static mode locks down access at boot, which is intended for unattended operation.